**Is script memory budgeted per script or per thread?**

*Planning how many scripts the agent can keep open in Claude Managed Agents with async tools.*

Per thread. In the Managed Agents beta (header `managed-agents-2026-04-01`), a thread's open scripts draw on one shared memory limit, and each script, its data, and its open calls count toward it. The limit isn't constant: it can be lower while other threads or sessions use a lot of memory, so a fixed script count isn't a dependable plan.

Once the limit is passed, the server ends one or more scripts and closes their open calls, and the agent gets an error. Don't read the ended script as the culprit, because it might not be the one that passed the limit.